A platform engineer at a logistics firm has built a bridge that feeds monitoring alarms into Claude Code, yet it never registers when he starts a session the ordinary way. The cause is the allowlist. His bridge is a channel, an MCP server that pushes events into a session. While channels are in research preview, each one must be on the approved allowlist to register, and custom channels aren't on it.

For building and testing, he starts Claude Code with the development flag, which bypasses the allowlist for the named entries once he accepts a confirmation prompt:

```bash
claude --dangerously-load-development-channels server:webhook
```

Only the allowlist is skipped. The `channelsEnabled` organization policy still applies, and Team and Enterprise organizations must explicitly enable channels. He should never use the flag to run a channel from an untrusted source.